**Choosing a basic type for a Ruby schema field**

The kind of value a field carries decides its type in an Anthropic Ruby SDK `Anthropic::BaseModel` schema. Text such as a full name uses `String`, which can also take validation, for instance `min_length: 3` on an airport code. A whole number like a count of stops uses `Integer`. A decimal like a GPS latitude uses `Float`. For a true/false flag such as "nonstop only", the type to write is `Anthropic::Boolean`.

```ruby
required :name, String, doc: "User's full name"
optional :max_stops, Integer, nil?: true
required :latitude, Float, doc: "GPS latitude"
optional :nonstop_only, Anthropic::Boolean, nil?: true
```